An agency builds the same event-registration agent for three clients: one on Microsoft Foundry, one on Amazon Bedrock, and one who asked for Claude Managed Agents. The agent must fill in sign-up forms on live websites, and the agency wants to know whether a single design covers all three.

It covers two. The browser use tool (`browser_toolset_20260801`) isn't currently available in Claude Managed Agents, so the third client needs another route, such as a Messages API request on the Claude API with the agency's application running the browser.

The tool is stable on these platforms:

- Claude API
- Claude Platform on AWS
- Amazon Bedrock
- Amazon Bedrock (bedrock-runtime)
- Microsoft Foundry
- Claude Models on Google Cloud (Anthropic managed)
- Claude Models on Google Cloud (Google managed)

The Foundry and Bedrock builds can therefore share the design, given a supported model such as claude-opus-5-6.